Claude Platform on AWS offers thinking, Claude's reasoning before it answers, through two APIs: the Messages API and Managed Agents. The same holds for the Claude API and for Claude Models on Google Cloud (Anthropic managed). On these three platforms the status is Available for all models in both APIs. Usage differs between the two, since the Messages API has thinking on by default and configurable through `thinking`, while Managed Agents keeps it always on.